**The core MCP specification covers interactive authorization**

The core Model Context Protocol (MCP) specification handles standard interactive user authorization by itself, so no authorization extension is needed for it. Its OAuth 2.0-based framework lets a user grant an MCP client permission to access a server on their behalf. The OAuth Client Credentials and Enterprise-Managed Authorization extensions are recommended for other scenarios, namely machine-to-machine and enterprise-managed access.